Access links for Zoom Events involve five APIs divided between reading and writing permissions. Creating an event access link, updating event access and deleting an event access link come under `zoom_events_access_links:write` or `zoom_events_access_links:write:admin`. Getting one link and listing an event's links come under `zoom_events_access_links:read` or `zoom_events_access_links:read:admin`. All four are classic OAuth scopes, as documented by the Zoom plugin in the `anthropics/knowledge-work-plugins` repository.